Mei edits a nonprofit's annual report in Google Docs. Reviewers have left margin notes and proposed wording changes throughout, and the draft also contains photos and a scanned infographic. She has been retyping the reviewers' feedback into Claude so it can help her respond.

The retyping can stop. With Claude's Google Workspace connectors, Claude can see comments and suggestions in Google Docs, and the Google Docs connector lets it read and work with them. Images are a different matter: Claude can't see them in a Google Doc. When Claude reads a Google Drive file it extracts text content only, and embedded images are not processed, so the photos and the infographic in Mei's report stay invisible to it.